An online furniture store uses Claude to prepare product photos by requesting shell commands that the store's server runs. When a resize script crashes, the server sends the crash text back exactly as it would send ordinary output, so nothing marks the step as unsuccessful.

The store is using the Claude API's bash tool (`bash_20250124`, no beta header required). It is a client tool: Claude names a command in a `tool_use` block, and the application runs it and answers with a `tool_result` block. That block has a flag for failures. Whenever a command fails or the bash session breaks, the application puts the error message in `content` and sets `is_error` to `true`, which marks the tool call as failed. In Python, with `content` as the `tool_use` block and `message` as the error text:

```python
result = {
    "type": "tool_result",
    "tool_use_id": content.id,
    "content": message,
    "is_error": True,
}
```